A grant-writing assistant needs Claude to read funding calls. Its developer has a saved PDF and a foundation's download link, but no idea how either becomes the string that a base64 `document` block in Claude's Messages API expects in its `data` field.

One Python expression handles both cases: get the bytes, encode them with `base64.standard_b64encode`, and call `.decode("utf-8")` to obtain a string. A local file is opened in `"rb"` mode. A remote one is fetched first.

```python
import base64
import httpx2

# Saved file
with open("document.pdf", "rb") as f:
    pdf_data = base64.standard_b64encode(f.read()).decode("utf-8")

# Or download, with pdf_url set to the link
pdf_data = base64.standard_b64encode(
    httpx2.get(pdf_url, follow_redirects=True).content
).decode("utf-8")
```

Either result goes into the block as `"source": {"type": "base64", "media_type": "application/pdf", "data": pdf_data}`.